**Q: Our worker fleet sends bursts of requests to Claude and sometimes gets told to slow down. The workers are written in several languages. What do I catch in each one?**

That response is HTTP 429, and every Anthropic SDK that uses typed exceptions has a class for it. Python, TypeScript and Ruby raise `RateLimitError`. Java and PHP throw `RateLimitException`. C# throws `AnthropicRateLimitException`. The usual handling inside that clause is to back off and retry.

One exception applies: the Claude API also returns 429 when a monthly spend cap is reached, and that kind of 429 is not retryable. The SDKs also retry automatically, and `max_retries` customizes that behavior.

```python
try:
    msg = client.messages.create(...)
except anthropic.RateLimitError as e:  # 429
    ...  # back off and retry
```